A project developer planning a carbon removal facility has been told to study the certifier's protocols before the next design meeting. He works in Claude and wants to know whether the certifier's plugin has any tools that deal with protocols.

The Isometric plugin for Claude has four. Isometric, which describes itself as the agentic certification platform for the industrial economy, lists 13 tools in the Claude marketplace, and these four share the `protocols_` prefix:

- `protocols_list`
- `protocols_get_metadata`
- `protocols_get_content`
- `protocols_analyze`

Carbon removal is one of the areas that Isometric says it brings onto its single platform, so the plugin is relevant to his project. To add it, he goes to claude.com/marketplace/plugins/isometric and selects "Add to Claude".